**The version byte as a validity check**

The version byte is the first byte of every leaf entry, the record of one event in the Access Transparency transparency log (beta, Claude Compliance API). A verifier that reads entries directly, for example from an entry bundle of consecutive raw leaves, rejects any version byte it does not know. It also rejects a leaf whose `type` is neither `anthropic_access` nor `cmek_preserve`, the two Access Transparency event types. New fields, new event types, and rule changes ship under a new version byte.